A market research agent reads dozens of reports in one long session. Its developer turned on automatic clearing of old tool output and expected a short recap of the early findings to remain in the transcript. No recap appeared.

Two separate Claude API features are easy to confuse here. Context editing prunes: the content it clears is removed and not replaced. Compaction summarizes. Both use betas, and their identifiers differ:

| Feature | Type | Beta |
|---|---|---|
| Context editing | `clear_tool_uses_20250919` or `clear_thinking_20251015` | `context-management-2025-06-27` |
| Compaction | `compact_20260112` | `compact-2026-01-12` |

The type `compact_20260112` is not one of the two context editing strategies. Because this developer wants a summary, compaction is the feature to use. Context editing suits tool outputs that are no longer relevant at all.